**Q: A library I use published new docs after Claude's training ended. Do I need to build my own scraper and search pipeline to get them to Claude?**

No. The Claude API offers web search / fetch tools for that need. They apply when Claude requires information past its training cutoff, such as recent docs, news or current events, and when it needs the content of a particular URL.

These tools are server-side, so you declare them in `tools` and they run on Anthropic infrastructure. Claude issues a search query or a URL, Anthropic executes the request, and the results are returned with citations. For your library, Claude could search for the new docs or fetch the page directly by its URL.